# Worked example: planning a support QA project on Zoom Scribe batch jobs

A developer wants to build a customer-support QA workflow with Zoom Scribe and consults the Samples Validation reference in the Scribe skill of the Zoom plugin, a partner-built Claude plugin. The planning runs through three checks.

**Checking the use case.** The reference reports that Zoom's blog posts on AI Services and Scribe reinforce a set of highest-value downstream uses. Customer-support QA workflows are on that list, along with searchable archives, compliance/audit logging, ticket enrichment and post-call summaries. The developer uses the posts to frame the scenario and nothing more, because the reference says endpoints and request shapes should come from the AI Services docs and the API Hub inventory.

**Sketching the server routes.** For batch mode, the developer writes down the helper routes that the reference takes from Zoom's official scribe-quickstart sample and calls a natural way to express them:

```
POST /batch/jobs
GET /batch/jobs
GET /batch/jobs/:jobId
GET /batch/jobs/:jobId/files
DELETE /batch/jobs/:jobId
```

The `:jobId` segment is a path parameter that stands for a particular job.

**Reviewing the runtime requirement.** The scribe-quickstart assumes Node `>=24`. The developer does not paste that into the new project straight away. According to the reference, the constraint is stricter than many deployment environments actually need, and it should not be copied unchanged until the runtime has been verified. The developer therefore checks the Node version of the deployment environment first and decides on the constraint afterward.